A knitting pattern helper adds 1 to every location number before showing it, on the assumption that APIs count from zero. Row references in custom lists look right, but links into PDF pattern booklets land one page too late.

The Claude API's citations feature, which returns the location of the passage behind each claim, uses a different starting number depending on document type:

| Document type | Citation `type` | Location | Starts at |
| --- | --- | --- | --- |
| Plain text | `char_location` | Character indices | 0 |
| PDF | `page_location` | Page numbers | 1 |
| Custom content | `content_block_location` | Block indices | 0 |

The fix is to branch on the citation's `type`. A `start_page_number` of 1 already means the booklet's first page and needs no adjustment, while a `start_block_index` of 0 means the first block supplied. End values are exclusive in all three formats.